**The 5-minute code lifetime and timeout retries**

The 5-minute lifetime of a Linked billing authorization code is also the window for retrying a code exchange that timed out. Linked billing is a beta feature of Claude Platform OAuth. A code works once, yet resending it after a timeout is safe. If the first attempt never reached `auth.claude.com`, a retry inside those 5 minutes succeeds. If the first attempt got through, the retry returns `invalid_grant` and changes nothing.